# Template: an email to your Anthropic account team before a ZDR rollout

Some steps in offering zero data retention (ZDR) to your customers on Claude Platform depend on your Anthropic account team. Keep the paragraphs below that fit your company and delete the rest.

> **Subject: Questions before we offer ZDR to our end customers**
>
> **Legacy ZDR.** Our workspaces have standard data retention, and we don't appear to have Legacy ZDR. We understand that accepting the Platform Zero Data Retention terms won't change this on its own. How do we get Legacy ZDR? We'll hold off on separating traffic until we've discussed it.
>
> **Cloud organization.** One of the organizations we linked in the Verification Portal is on a cloud platform. Could you check whether it's set to **Customer use**?
>
> **Offerings without prompting.** Our end users can't direct or prompt the model. We've classified each offering in our product. Can you confirm whether we have only non-promptable offerings? Please also tell us how the eligibility check applies to us, how we should separate traffic, and how many user profiles we need.

**Why the cloud paragraph matters.** Accepting the terms in a linked Claude API organization covers only linked organizations that have the **Customer use** setting and aren't HIPAA-ready.

**Why the last paragraph asks for confirmation.** End users are people outside your company who use your product or service. You can do without the terms for non-promptable offerings only after the account team confirms that those are the only kind you have.